An app instrumented with OpenTelemetry and launched through Claude Code's Bash tool used to pick up the CLI's own OTLP endpoint. Release 2.1.128 ended that by changing what child processes inherit from Claude Code. Four kinds of subprocess are affected: Bash, hooks, MCP and LSP. The variables they stopped inheriting are those matching `OTEL_*`.